**Pulling Claude cost data with AWS credentials**

An AWS access key ID, secret access key and session token authenticate a cost request on Claude Platform on AWS, where curl signs the call with SigV4 through `--aws-sigv4` and sends no bearer header. The region goes into both the URL and the signing string, and a workspace ID travels in its own header. This is the AWS form of the beta Get Cost By Dimension endpoint, at the path `/v1/organizations/analytics/cost`:

```bash
curl -G https://aws-external-anthropic.$AWS_REGION.api.aws/v1/organizations/analytics/cost \
    -H 'anthropic-version: 2026-10-21' \
    -H 'anthropic-beta: analytics-usage-cost-2026-08-24' \
    --aws-sigv4 "aws:amz:$AWS_REGION:aws-external-anthropic" \
    --user "$AWS_ACCESS_KEY_ID:$AWS_SECRET_ACCESS_KEY" \
    -H "x-amz-security-token: $AWS_SESSION_TOKEN" \
    -H "anthropic-workspace-id: $ANTHROPIC_AWS_WORKSPACE_ID" \
    -d 'starting_at=2026-09-01T00:00:00Z'
```